**Slower but cheaper stays in the running**

Suppose one Claude API setup trails another in seconds by more than the noise, yet costs less per task or scores higher on quality. The screening round does not eliminate it on speed, because that requires it to offer neither advantage. Likewise, falling short of the quality bar removes a setup only when the gap exceeds a margin fixed beforehand. A measured latency search calls the configurations that do fail these checks clear losers, and its quick first pass drops only those.